The Brand24 app for Claude, a social listening app in the Claude marketplace, provides four tools. Its listing names them as follows:

- `brand24_account_events`
- `brand24_project_stats`
- `brand24_project_sources`
- `brand24_topics_overview`

All four names begin with the prefix `brand24_`, and two of them continue with `project_`. The app as a whole lets users ask Claude about their brand, competitors or campaigns using their Brand24 data.